**Could something outside my request JSON invalidate Claude's thinking blocks? My diff is clean but `prefix_binding_mismatch` keeps appearing.**

Yes. That reason, reported in `input_transformations` under the `thinking-binding-controls-2026-08-01` beta header, means that what came before a thinking block isn't what the block recorded. When `system`, `tools`, and `messages` seem the same, three causes are worth checking:

- An image or document URL whose content changed while the URL text stayed the same.
- An MCP server that changed its tool list during the conversation; pinning the server's tool list addresses this.
- A thinking block that was left out, moved, or put back.

The first two happen on another server, which explains a clean diff. The third is in your own array, so compare thinking blocks and their order too.